**I ran `/plugin` through `claude -p` and got "/plugin isn't available in this environment." Does that mean plugins don't work in non-interactive mode at all?**

Plugins work; only the command is unavailable. In a non-interactive `claude -p` run of Claude Code, `/plugin` doesn't run, and Claude replies `/plugin isn't available in this environment.` Any plugins you've already installed still load in that run. To install or manage them, use the `claude plugin` commands from your shell instead, for example:

```bash
claude plugin install formatter@your-org --scope project
claude plugin list
```

Do the install first, then start your `claude -p` run with the plugin in place.